A board-game publisher wants a tidy-up script that clears out superseded rulebook drafts Claude produced in chats. The developer assumes that each draft can be removed individually, all in the same manner.

Claude's Compliance API treats deletion of a generated file differently depending on its ID. A chat message's `generated_files` array holds two forms, so the script should read the prefix first:

- `claude_gen_file_...`: the file cannot be deleted on its own. The file endpoints (`/v1/compliance/apps/chats/files/*`) reject this form with a 400 `invalid_request_error`, `Invalid claude_file_id format`, so the script should skip these drafts and report them.
- `claude_file_...`: a separate documented procedure, covering content that remains after a delete, applies, and the developer should follow its steps.

The script can therefore promise no individual removal for drafts in the first group.